**The returns-analysis skill**

`returns-analysis` is a skill included in the Valuation Reviewer plugin in the Claude marketplace on claude.com. It builds quick IRR/MOIC sensitivity tables for evaluating private equity (PE) deals. IRR is the internal rate of return, and MOIC is the multiple on invested capital. The skill models returns across scenarios for five variables: entry multiple, leverage, exit multiple, growth and hold period. One stated use is sizing up a deal.